Olu, a game studio's only sysadmin, planned to start the proxy for his Claude Code runners by hand from his own SSH login and leave it in a terminal. Claude Code's self-hosted Agent Proxy (public beta) is set up on a Linux VM as a systemd unit under its own non-root account instead.

He saves the unit as `/etc/systemd/system/agent-proxy.service`. These lines of its `[Service]` block decide who runs what:

```ini
User=agent-proxy
Group=agent-proxy
ExecStart=<the proxy account's claude> self-hosted-agent-proxy run
```

The placeholder becomes the full path of the `claude` installed for that account. With `/var/lib/agent-proxy` as the home folder, that is `/var/lib/agent-proxy/.local/bin/claude`. Olu also makes sure that nothing but root and the `agent-proxy` account can change the proxy's program, its settings and its request hooks, which rules out write access from his personal login.